**Status data and the end of service on an Enterprise Frontier Safeguards platform**

A platform, in this setting, is a company that offers Anthropic's Enterprise Frontier Safeguards (EFS) to its own customers. What it knows about a customer's standing comes from status fields and events, and these have three parts: status values, features, and a status change event.

Status values are read from the customer's user profile under `programs.efs` (`Programs.Efs` in the C# and Go SDKs). The value `rejected` in `programs.efs.status` is one example. Features carry a state of their own. When a feature the platform relies on reads `inactive` and the platform did not remove the customer's eligibility mark, the platform asks its Anthropic account team. The status change event is `user_profile.program_status_updated`. It is delivered through organization webhooks, which exist only on Claude Platform, and it does not report every change, so scheduled retrieval of each user profile remains necessary.

Ending EFS for a customer involves a separate set of three actions. The platform can move the customer's traffic off EFS, it can remove the customer's eligibility mark, or it can delete the customer's user profile.

The two sets meet at several points. A `rejected` status calls for moving the customer's traffic off EFS, since Anthropic can withdraw approval and then refuse the customer's requests in a workspace with EFS on. After the platform removes the eligibility mark, a `null` value in `programs.efs` is expected. A deleted user profile shows up as a 404 error when the platform retrieves the profile that an event's `data.user_profile_id` names.

One exception applies. For a customer who receives zero data retention (ZDR) instead of EFS, the rules for stopping ZDR replace the usual responses to `rejected` and `inactive`.